**Q: I cloned anthropics/cwc-workshops expecting the Research Desk on main to be a finished demo I could just read through. Isn't it complete?**

It isn't; the Research Desk is a build-it-yourself workshop for Claude Managed Agents. The `main` branch leaves five pieces as numbered `TODO(workshop-N)` stubs:

- the chat round-trip (sending a message and streaming the reply)
- the agent definitions
- the memory mount
- the outcome kickoff
- the dispatch handler

`WORKSHOP.md` is the full guided walkthrough. It is organized into acts, which take you through filling in those stubs. If you want to read completed code, the finished versions of the stubbed files are in the `solutions/` directory.